# Why Claude Code prints `Illegal instruction`

Claude Code's native binary is compiled machine code, so it runs only on a processor that supports the instructions it uses. When either the `claude` command or the installer prints `Illegal instruction`, the binary uses CPU instructions that the processor does not support. Two causes explain the message.

The first is an architecture mismatch, in which the installer downloaded a binary for the wrong kind of processor, such as an x86 build on an ARM server. On macOS or Linux, `uname -m` reports the machine's architecture. In PowerShell, `$env:PROCESSOR_ARCHITECTURE` does the same. A result that differs from the binary that arrived belongs in a GitHub issue at https://github.com/anthropics/claude-code/issues.

The second is a missing instruction set. On x64 Linux, the Claude Code binary requires SSE4.2. Older processors do not have it, and a virtual machine can hide it from the guest system. One command tests for it:

```bash
grep -m1 -ow sse4_2 /proc/cpuinfo
```

Empty output means that SSE4.2 is missing.

No native-binary workaround exists for this error. Switching to an alternative install method resolves neither cause, because those methods download the same native binary. Status is tracked in issue #50384 of the `anthropics/claude-code` repository, and a report should state the CPU model. The command that prints it depends on the operating system:

```bash
# Linux
grep -m1 "model name" /proc/cpuinfo

# macOS
sysctl -n machdep.cpu.brand_string
```